Priyanka is building an internal catalog of Model Context Protocol (MCP) servers for her engineering team, and she wants to fill it from a public listing. Her manager asks whether that listing is stable enough to build on and forget.

The listing is the MCP Registry, served at `https://registry.modelcontextprotocol.io`, and it is currently in preview. Until it reaches general availability, breaking changes may occur and its data may be reset. Priyanka should therefore tell her manager that the integration may need rework and that entries she sees today could be wiped in a reset.

When she notices something broken along the way, the place to report it is the issue tracker of the registry's GitHub repository: https://github.com/modelcontextprotocol/registry/issues.